**How does Claude work out which Teams team and channel I mean? We run the local Microsoft 365 connector for Claude Desktop, and the channel tools want IDs that nobody here knows.**

Two optional scopes handle that lookup: `Team.ReadBasic.All` and `Channel.ReadBasic.All`. They let the connector list the user's teams and their channels, which is how it finds the IDs that the channel-message tools take. The listing tools are `teams_list_teams` and `teams_list_channels`.

Listing a channel's messages is a different permission, `ChannelMessage.Read.All`, which requires tenant-admin consent. None of the three is in the standard read set. An administrator adds them to the `scope` field of the connector's `managedMcpServers` entry, lists the standard scopes to keep, and makes sure that each scope is consented on the app registration.